Reinforcement learning from human feedback (RLHF) is a training technique applied to a language model that has already been pretrained. Its goal is to make the model behave in ways consistent with human preferences. That can mean following instructions more effectively or acting more like a chatbot. Anthropic has trained Claude using RLHF so that Claude is a more helpful assistant.